`model_breakdown[].estimated_cost` is where the Claude Code Analytics API, an Admin API, reports cost. Every Claude model listed in a record has its own `estimated_cost` object with two fields: `amount`, counted in cents, and `currency`, which is always `USD`. The figures are estimates. Dividing `amount` by 100 gives dollars, so the object shown here stands for $1.13.

```json
"estimated_cost": {
  "currency": "USD",
  "amount": 113
}
```